A hiking-trail guide ships as a web app plus four background workers, all sharing one endpoint and one sign-in setup for Claude in Microsoft Foundry. The team plans to move Claude Haiku 5.5 from Hosted on Anthropic to Hosted on Azure and would like to touch as few settings as possible.

A change of hosting option is made by creating a new deployment, and its location decides how much has to be edited. If the new deployment goes into the existing Foundry resource, the endpoint URL and authentication stay the same, and only the deployment name in `model` changes. If it goes into a newly created resource, the endpoint and credentials must be pointed at that resource as well.

The team reuses its resource and names the new deployment `trail-guide-azure`. In Python, the existing `AnthropicFoundry` client stays as it is:

```python
message = client.messages.create(
    model="trail-guide-azure",  # new deployment name
    max_tokens=1024,
    messages=[{"role": "user", "content": "Hello!"}],
)
```